# Worker credentials for self-hosted sandboxes, platform by platform

In Claude Managed Agents (beta), a self-hosted sandbox runs the agent's tool calls through a worker, a process on your infrastructure that polls an environment's queue. How that worker proves its identity depends on where you use Managed Agents. On the Claude API, it presents an environment key generated in the Claude Console. On the two cloud platforms below, those Console keys don't work, and the worker uses the platform's credentials. The same substitution applies to requests from your own machine: platform credentials replace the Claude API key.

| Platform | Worker credential | Grant |
|---|---|---|
| Claude Platform on AWS | AWS IAM (SigV4), or an API key generated in the AWS Console | `AnthropicSelfHostedEnvironmentAccess` managed policy plus two STS actions |
| Claude Models on Google Cloud (Anthropic managed) | Google Cloud credentials | `roles/claude.user` on the project |

**AWS.** The managed policy is attached to the IAM principal that the worker runs as. That principal additionally requires the AWS Security Token Service actions `sts:GetWebIdentityToken` and `sts:TagGetWebIdentityToken`, which you grant in a policy that you write yourself.

**Google Cloud.** Here you don't run a prebuilt worker. You build one that calls the Environments Work endpoints directly and supply it with the environment ID. Generating an environment key and installing the `ant` CLI on the worker host both drop out of the setup, although your own machine still needs the `ant` CLI or an SDK. The `roles/claude.user` role covers all the permissions that a worker requires. Keep the worker's credentials where the agent's tool calls cannot reach them.